**Q: Which parts of the privacy policy does privacy-legal's policy-monitor compare a proposed practice against, and how are results scored?**

In direct query mode, where the user describes a proposed practice, the policy-monitor skill of the privacy-legal plugin (anthropics/claude-for-legal) runs a policy diff with six checks:

1. Data categories
2. Purposes
3. Third parties / subprocessors
4. Retention
5. User rights
6. Disclosure / notice

The diff is a table that sets what the current policy says beside what the proposed practice involves, for example the policy's retention commitment beside the implied retention. Each check then gets one of three verdicts: Covered (green), Gap (yellow) or Conflict (red). The skill's instruction is to check the practice against every relevant section of the current policy.